**Q: When I ask Claude why my Levels data looks the way it does, what are the explanations based on?**

According to the Levels listing in the Claude marketplace, explanations of your data draw on Levels' own blog and its biomarker guides. The listing presents this under the label "Grounded answers." The claim comes from Levels' listing, and both bodies of material that it names belong to Levels, the service that connects a continuous glucose monitor, food logs and lab results. The data being explained is what the Levels connector brings into Claude, such as glucose readings and spikes, trends of up to 12 months, meals and lab results.